A florist is reviewing design options for six upcoming social posts. She has chosen favorites for five dates, but for the sixth she wants one option redone. She wonders whether that restarts the whole batch and when she can move on to captions.

The canva-creator skill in Anthropic's small-business plugin (GitHub repository anthropics/knowledge-work-plugins) settles this at Checkpoint 2, the approval stop at the end of Canva design generation. Each social row of the posting calendar gets several candidate designs, three by default. Checkpoint 2 is satisfied once the owner has picked one design per calendar row. If she asks for a regenerate, the skill instructs Claude to regenerate only that one candidate and leave the others as they are. After her sixth pick, the campaign moves to Stage 4, copy drafting.